**Briefing: The "Agent Battle" Workshop at Code w/ Claude 2026 San Francisco**

Code w/ Claude is Anthropic's developer conference. The program of its 2026 San Francisco edition listed a workshop titled "Agent Battle: Mine the most diamonds in 45 minutes," which was set up as a contest among the people in the room.

*When and where.* The workshop was scheduled for May 7, 2026, in San Francisco, USA. Its slot ran from 3:00 PM to 3:45 PM, a span that matches the 45 minutes named in the title.

*Who.* Matt Roknich of Anthropic was the listed speaker.

*What was billed.* Anthropic described the session as a "head-to-head agent build-off on a shared game harness," meaning that competitors' agents were to run on one common game setup. Each participant was to build an agent and submit runs of it. Scores were to stream to a leaderboard on the big screen, along with a live feed of the game. The listing closed with a challenge to attendees: "Can you build the top-performing agent in the room?"

*The wider event.* Anthropic recorded keynotes, demos and conversations with the teams behind Claude at Code w/ Claude 2026 San Francisco, and it offers those recordings for replay.